A contractor is building a member-management tool for an online tutoring company. Her HTTP wrapper puts every secret in the `x-api-key` header, and she has been told that this job uses a sign-in token. She is unsure where it goes and who can get one.

For Claude Platform's Admin API, which manages an organization programmatically, an access token has to carry the `org:admin` scope. It is sent in the `authorization: Bearer` header, so her wrapper needs a path that sets that header. A user needs the admin role to obtain such a token, which means someone with `admin` in the organization has to sign in.

With the latest `ant` CLI, that admin runs the following in a shell kept for administration:

```bash
unset ANTHROPIC_API_KEY
ant auth login --profile admin --admin
export ANTHROPIC_AUTH_TOKEN=$(ant auth print-credentials \
  --profile admin --access-token)
```

The SDK's default client reads the token from `ANTHROPIC_AUTH_TOKEN`.